On the night shift at a mobile carrier, a network operations lead watches alarms pile up faster than his team can read them. He wants fewer pointless warnings and some advance notice of real outages.

UST IntelliOps addresses both wishes. It is the telecom offering from UST, a global digital transformation company whose work includes network operations. The UST case study on claude.com says that UST IntelliOps uses Claude for two jobs. The first is to predict cellular network failures. The second is to cut alert noise for operations teams.

UST IntelliOps is one of the systems into which UST now embeds Claude for clients, after first proving Claude inside its own engineering organization. In telecom, as in healthcare and banking, UST pairs Claude with human approval steps and audit controls.